**Q: I expected separate classes for success and failure results in the Python Agent SDK. Where are they?**

There is only one class. In `claude-agent-sdk` for Python, the `ResultMessage` dataclass (the final message with cost and usage information) flattens every variant into a single shape, and its `subtype` string tells you which variant you received. The five possible values are:

- `"success"`
- `"error_during_execution"`
- `"error_max_turns"`
- `"error_max_budget_usd"`
- `"error_max_structured_output_retries"`

The subtype determines which of the other fields get populated, and any field that doesn't apply to the returned subtype is `None`. Branch on `subtype` before reading the rest. For example, `result` is `None` on the four `error_*` subtypes, and `errors` is filled in only on those.